**Q: An ID-JAG arrives at my MCP Authorization Server's token endpoint. It came from the company's identity provider, so can I just decode it and issue a token?**

Decoding isn't enough; you have to validate it. In MCP Enterprise-Managed Authorization, the MCP Authorization Server validates each ID-JAG (Identity Assertion JWT Authorization Grant) issued by the enterprise identity provider (IdP) before returning an MCP access token. Typically that involves:

- verifying the JWT signature against the IdP's JWKS endpoint
- checking the token's audience
- checking its issuer
- checking its expiration

For the audience check, note that MCP clients set the `audience` parameter to the issuer identifier of the MCP Authorization Server when they request the ID-JAG.